**Deciding whether to add a wrapper for tool calls**

Start by looking at what a Claude API response contains. If all the `tool_use` blocks that the task requires already arrive in the same assistant turn, no extra machinery is called for. If calls come one by one and each adds a round trip, a wrapper tool that bundles invocations for your code to unpack is one thing to try. That wrapper is the batch tool from the Claude Cookbook recipe of March 5, 2025, which treated it as optional rather than required.